"Where does the CLI keep my token?" asks a developer building a ski-resort snow-report generator. He has logged in with `ant auth login` and is now searching his home directory, hoping to find the value and drop it into a desktop HTTP client for a Claude API test.

No searching is needed, because the `ant` CLI prints it on request:

```bash
ant auth print-credentials --access-token
```

The output is the access token of the active profile, the login that the CLI is currently using. If the token is expired or near expiry, the command refreshes it before printing. He sends the value to the Claude API in the `Authorization` header as `Bearer <token>`, and leaves `x-api-key` out, since that header is only for API keys. To check whose token he is getting, `ant auth status` shows the organization and workspace he is logged in to.